An operations analyst has written down five typical requests her colleagues make. She wants Claude Code to handle them well but doesn't know which files belong in the package she is building.

Step 2 of the process in plugin-dev's skill-development skill turns such examples into a plan. Each example gets two passes. First, consider how the request would be carried out from scratch. Second, identify which scripts, references and assets would help when the same workflow is run repeatedly.

In a skill, scripts are executable code, references are documentation loaded into context as needed, and assets are files used in Claude's output. Running both passes over all five requests leaves the analyst with the step's result: a list of the reusable resources to include in the skill.